**Showing "according to…" without looking up the document**

An assistant that prefixes claims with the document name needs no extra lookup, because each search result citation from the Claude Messages API already echoes the identifiers supplied with the retrieved passage. One identifier is guaranteed to be a string and the other may be null, so the display code must check before formatting. The dependable one is `source`, and the nullable one is `title`.

```python
if citation["title"] is not None:
    prefix = f"According to {citation['title']} ({citation['source']}):"
else:
    prefix = f"According to {citation['source']}:"
```